**Side by side: how the Claude API prices the bash tool and the code execution tool**

A team building a log-analysis assistant is weighing two tools whose costs are measured in different units.

**Bash tool: tokens.** Its definition adds a fixed number of input tokens to a request: 325 on Claude 4.7 and later models and on Claude Mythos Preview, or 244 on Claude 4.6 and earlier models. That amount comes on top of the tool use system prompt, which the API adds per model whenever any tool is present. The variable part comes from what commands return. Output on stdout and stderr, error messages and large file contents all consume further tokens, so printing a whole log file raises the bill.

**Code execution tool, alone: tokens plus time.** Execution time is tracked separately from token usage and has a minimum of 5 minutes. The first 1,550 hours each month are free for the organization, and each additional hour costs $0.05 USD per container. A month with 1,800 container hours has 250 billable hours, or $12.50. Attaching log files has a side effect: they are preloaded onto the container, so the time is billed whether or not the tool gets called.

**Code execution tool, with a web tool: tokens only.** If the same request includes `web_search_20260209` or `web_fetch_20260209`, or a later version of either, code execution calls carry no charge beyond standard input and output tokens. The web tools keep their own pricing on the Claude API: web search costs $10 USD per 1,000 searches, and web fetch has no charge beyond tokens.

To forecast bash, estimate output volume. To forecast code execution, first check for a qualifying web tool, and estimate hours only for requests without one.